Mei-Ling is a junior developer writing her first Terraform lookup. She has the ID of the place where her company's Anthropic traces are sent, and she is unsure how many fields she has to fill in to read its settings.

She needs one. In Anthropic's Terraform provider (`anthropics/anthropic`, in public beta), the `anthropic_telemetry_destination` data source reads an OpenTelemetry destination, and its single required argument is `destination_id`, a string holding the destination's ID in the form `tdst_...`.

```hcl
data "anthropic_telemetry_destination" "main" {
  destination_id = "tdst_..."
}
```

All of the data source's other attributes, such as `endpoint_url`, `state` and `workspaces`, are read-only. Mei-Ling doesn't set them in the block; the provider returns them once it has read the destination.